**How to make a Claude Slides deck with no files and no design system**

Claude Slides builds slide decks inside a conversation with Claude. You can use it even when the content is still in your head and no design system (the setup that gives decks your brand's fonts and colors) exists in Claude yet.

1. **Open a starting point.** Ask in any conversation, or open Artifacts in the sidebar and start a deck under Make something new. The second route opens a conversation in which you describe the deck.
2. **Get the content out.** Paste in rough notes, or talk through what you want to say using dictation or voice mode.
3. **Settle the outline first.** Ask Claude for an outline and correct it. Ask for the deck after that.
4. **Answer any questions.** When a request is short, Claude may ask a few questions or offer a short outline before building. When it carries a lot of information, Claude may start building at once.
5. **Give it a look to match.** If you have an old deck or a brand file, attach it and ask Claude to match its look. To have every future deck start on brand, set up a design system in Claude.
6. **Fill the gaps.** Rough notes may lack a figure that a slide needs. Claude is designed to ask you for a missing fact or figure, or to put a visible placeholder on the slide and mention it in its reply.
7. **Review before presenting.** Always go through the deck yourself. Look at each place where Claude made an assumption, and check the figures against your source material.